**Q: Quickest way to verify OAuth discovery for a Claude connector?**

Request each discovery document from a public network:

```bash
curl -i https://your-server.example.com/.well-known/oauth-protected-resource
curl -i https://your-server.example.com/.well-known/oauth-authorization-server
curl -i https://your-server.example.com/.well-known/openid-configuration
```

The first request fetches the protected resource metadata and should return `200` with valid JSON. If your MCP endpoint has a path such as `/mcp`, append it to that well-known path. The other two requests fetch authorization server metadata, and only one of them needs to answer. In a cross-host setup, where the authorization server and the MCP server use different hosts, send the protected-resource request to the MCP server and the two authorization-server requests to the authorization server's issuer host.